A hotel group gives each of its 12 properties a separate Claude project area and plans one link per property between its concierge agent and that hotel's tool server. The engineer intends to script the setup with the API key already in the pipeline.

On Claude Platform the links are MCP tunnels and the areas are workspaces, and the plan hits two constraints.

The first is the credential. MCP tunnels aren't managed with an API key. The script needs an access token with `workspace:manage_tunnels`, obtained through Workload Identity Federation.

The second is the count. Each tunnel is created in a workspace, but the cap of 10 active tunnels applies across the whole organization. Twelve workspaces don't bring twelve separate allowances, so one active tunnel per hotel would exceed the cap by two. The design has to fit within 10 active tunnels in total.